**Q: Can a hook in Claude Code step in when the model gets switched mid-session? I'd like a say before it happens.**

Yes, starting with Claude Code 2.1.251. That version added two hook events for model switches, `PreModelSwitch` and `PostModelSwitch`. With them you can block a model switch, confirm it, or annotate it.

The same release also gave more information to `SessionStart` hooks that run on resume. As of 2.1.251, those resume hooks receive the session's staleness and the estimated re-cache cost. So two kinds of hook gained something in that version: the new pair covering model switches, and the existing `SessionStart` resume hooks.